Not every Claude Code option lives in a settings file such as `~/.claude/settings.json`. A handful of keys are stored in a separate file, `~/.claude.json`. Someone looking up keys in the Claude Code settings reference finds this handful listed next to the keys read from settings files, and can tell them apart by the scope column, which shows `Global config` for each key kept in `~/.claude.json`.